**Q: If I unlink a Sign in with Claude user in the Claude Console, or they do it themselves, will my server get a message? I'd like to skip error handling in the refresh code.**

Keep the error handling. Anthropic doesn't notify your app when a sign-in connection ends, whether the user unlinked it on claude.ai or it ended some other way. A sign-in connection, in the Sign in with Claude beta, is the lasting link behind the refresh tokens you store, and the refresh token stops working as soon as it ends. Your refresh code therefore has to handle `invalid_grant`: treat the user as signed out and send them to sign in again with offline access. With per-device tokens, let the user start that sign-in, since it ends their tokens elsewhere.